A property management company has two MCP servers behind one Claude Enterprise MCP tunnel, one for work orders and one for lease dates. After a teammate asks Claude to list open work orders, the developer sees several `request completed` lines in the log of `mcp-proxy`, the tunnel stack's proxy, and can't tell which one counts.

Two fields settle it. The `request_host` field holds the connector's hostname, so it identifies the server that the request was for. The `status` field holds the response that your MCP server gave.

With a route named `orders` and the tunnel domain `abc123.tunnel.anthropic.com`, the developer picks the line whose `request_host` is `orders.abc123.tunnel.anthropic.com`. If its `status` is `200` or `202` at the time of the request, the tunnel works. The time matters, so match the line to the moment of the teammate's call, and read the log within 2 minutes of it.